**Pre-flight checklist: before you call CreateSession**

Some choices about a Claude Managed Agents session (beta, header `anthropic-beta: managed-agents-2026-04-01`) can be made only at creation. Go through these items before sending `POST /v1/sessions`.

1. **Does the agent exist?** Every flow begins with an agent, the saved configuration that a session references. If you have none, call `POST /v1/agents` first, because a session requires a pre-created agent.

2. **Will the session need vaults?** Pass `vault_ids` now. The field is create-only, and UpdateSession (`POST /v1/sessions/{session_id}`) rejects it.

3. **Might you ever want a spending cap?** Set `budget` now. A session created without one cannot be given one later.

4. **Is the amount in the right unit?** Budget amounts are in cents, so "500" means $5.

Other things can wait, because UpdateSession handles them afterwards:

- `title` and `metadata` can be edited.
- `agent.tools` and `agent.mcp_servers` can be changed, provided that the session is `idle`.
- An existing cap can move up or down. The new value has to be greater than the list cost that the session has consumed so far. A session capped at "500" that has used $3 of list cost could be lowered to "400" or raised to "900", but it could not be lowered to "250".

One update deserves a second look before it is sent. Setting `budget` to `null` removes the cap, and that step goes in one direction only, since the session cannot receive a budget again. If a job merely needs more room, raise the number and keep the cap in place.